**Will the charges look any different once we migrate from Amazon Bedrock to Claude Platform on AWS, or is billing untouched?**

One thing changes: the billing channel moves from native AWS service to AWS Marketplace. AWS is still the invoicing party, and AWS commitment retirement carries on as well.

Authentication is the other constant. AWS IAM with SigV4 remains an authentication method on Claude Platform on AWS, although the SigV4 service name becomes `aws-external-anthropic`.

Watch the commercial side separately, since negotiated discounts and AWS Marketplace private offers don't transfer automatically between Amazon Bedrock and Claude Platform on AWS. Your Anthropic account representative helps set up terms for the new platform.